# Troubleshooting: 404 `thread_not_found` on a message thread

**Applies to:** message threads (beta) on the Claude Messages API, where a continue request sends only new messages and refers to a conversation stored on the server.

**Symptom.** A request with `"thread": {"type": "continue", ...}` returns a 404.

**Confirm the error first.** Read `error.details.error_code`. Only the value `"thread_not_found"` means that the API couldn't continue the thread. An unknown model also produces a 404, and that case has nothing to do with threads.

**Possible causes.** The error doesn't state a reason. Causes include these:

- The thread expired.
- The previous turn was never stored. This happens, for example, when a fallback model wrote it, or when it ended in a tool call that `max_tokens` cut off.
- The new messages introduce something the stored conversation can't accept, such as the first image in a conversation that had no images.
- The caller isn't the one that created the thread: the organization, workspace, user or service account differs.

**Fix.** Replay the conversation. Take the complete history from the application's own copy and send it as a new request with `"thread": {"type": "create"}`, including `system` and `tools` again. Later turns continue from the `id` of that new response.

**If the error returns immediately.** A second `thread_not_found` on the continue request right after a replay suggests that the API may be unable to store this conversation, a very large one for instance. Drop the `thread` field and send the conversation in full.

**Prevention.** The identity cause is avoidable. Keep one API key and one workspace for the life of a thread, and on Claude Platform on AWS keep one IAM role or user.